A team running a self-hosted Claude Managed Agents deployment needs an authorization server to accept the workload authorization grants that the deployment signs. One option is Keycloak, the open-source identity and access management server. Choosing it comes with a gap: a grant's `resource`, `agent_id`, and `typ` go unchecked. A dedicated realm, one user per agent, and a required `platform` claim stand in for them, which is why no step of the Keycloak setup is optional.